**A turn stops while nobody is watching**

Priya, a data analyst, left Claude Code rewriting a report script on Fable 5.1 and went to a meeting. She came back to a stopped turn.

Midway through the session, Claude Code had shown the Fable usage-credits consent prompt, which asks you to confirm that continuing will use usage credits. When that prompt is dismissed or closes unanswered, Claude Code can end the turn with one of three messages:

```text
Fable limit reached · continuing on Fable 5.1 uses usage credits, and the prompt to confirm went unanswered · nothing was sent · answer it where this session is running, or /model to change
Fable 5.1 now uses usage credits · the prompt to confirm went unanswered · nothing was sent · answer it where this session is running, or /model to change
Claude stopped here because Fable 5.1 now requires usage credits.
```

The error is about the missing answer, and it can appear whether or not a quota was reached. Priya sends another prompt and answers when asked again.